**What ships with the hook-development skill**

Anthropic's claude-plugins-official repository contains plugin-dev, a toolkit for building Claude Code plugins. One of its seven skills, hook-development, covers hooks, which are event-driven automation scripts that execute in response to Claude Code events. Alongside its written guidance, the skill bundles two directories of shell scripts that serve different purposes.

The `examples/` directory holds working hook scripts. It contains three of them. `validate-write.sh` demonstrates validation of file writes, `validate-bash.sh` demonstrates validation of Bash commands, and `load-context.sh` shows how to load context on SessionStart, the event that fires when a session begins.

The `scripts/` directory holds development tools for people who write hooks. Its three utilities are `validate-hook-schema.sh`, `test-hook.sh` and `hook-linter.sh`. The first two deal with a plugin's hook configuration and with trial runs of hooks. The third, `hook-linter.sh`, examines hook scripts and checks them for common issues and best practices. The two directories are therefore easy to tell apart: `examples/` shows what a hook script looks like, and `scripts/` helps an author check the hooks they have written.

For material beyond its own files, the skill names two outside resources. The official Claude Code hooks documentation is at https://docs.claude.com/en/docs/claude-code/hooks, and the security-guidance plugin in the marketplace is where the skill sends readers who want to see further hook examples.